**Paging through a chat's messages**

Moving to the next page of a chat's history in Anthropic's Compliance API means sending the `after_id` query parameter, and moving to the previous page means sending `before_id`. The values come from the latest response and look like `eyJtc2dfdXVpZCI6ICI3YzFlOWQ0Yi0uLi4ifQ==`. Pass them along untouched, without decoding, because their format can change with no notice. The Get chat messages endpoint supplies the forward cursor as `last_id` and the backward cursor as `first_id`, and it signals that further messages remain through `has_more`, which defaults to false.